**feature-risk-assessment: the citation check**

The feature-risk-assessment skill in Anthropic's claude-for-legal product-legal plugin carries a warning about the authorities it cites. Any cases, statutes, regulations or enforcement actions in an assessment, especially under Regulatory landscape or Precedent, were generated by an AI model and have not been verified against a primary source. Before the document goes to a decisionmaker, the skill says to verify each citation in a legal research tool (Westlaw, CourtListener or the firm's research platform) for accuracy, good law status and current enforcement posture. Its stated reason: "A risk assessment built on a fabricated enforcement action is worse than no assessment."